More than 5% nulls in a column triggers a warning, and more than 20% raises it to an alert. Under that rule a column that is 8% null would be warned about, while one that is 30% null would be alerted on. The two cutoffs are the null-rate thresholds of the `/explore-data` skill, which belongs to the data plugin in Anthropic's knowledge-work-plugins repository on GitHub.